**Our monorepo is pretty unusual. Is there any common playbook for Claude Code at scale, or is every setup a one-off?**

Both are partly true. Anthropic's article "How Claude Code works in large codebases" says that configuring Claude Code for a large codebase depends heavily on how that codebase is structured. Even so, Anthropic saw three patterns consistently across the successful deployments it observed. The first is making the codebase navigable at scale, so Claude can find the right context. The second is actively maintaining CLAUDE.md files, the context files Claude reads automatically, as model intelligence evolves. The third is assigning ownership for Claude Code management and adoption.